An estimator at a machine shop opens a quoting sheet and finds the line "op 20: 9.5 min/pc". She has to decide whether to price from it, but nothing tells her how the figure was produced.

The `quote-build` skill in Anthropic's Claude for Manufacturing plugin, kept in the GitHub repository anthropics/claude-plugins-official, addresses this in its reference file `hours-ladder.md`. The file requires every machine hour on the internal sheet, the estimator's working document, to say where it came from.

The file gives its reason using that same figure. Someone handed "op 20: 9.5 min/pc" cannot tell a number read off a current routing from one that Fusion produced with library feeds, and those two numbers deserve very different amounts of trust. With the origin stated for each hour, she can see which kind she is holding.